# How Claude SDK helpers adapt a schema for structured outputs

Structured outputs, the Claude API feature that makes Claude's response follow a JSON schema, support only a subset of the JSON Schema language. A schema written for an application often goes beyond that subset. Most Claude SDK helpers close the gap by transforming the schema before sending it.

The transformation makes four changes to the schema:

1. Unsupported constraints, for example `minimum`, `maximum`, `minLength` and `maxLength`, are removed.
2. Each removed constraint is written into the description of its field.
3. Every object receives `additionalProperties: false`.
4. String formats are filtered down to those on the supported list.

Consider an integer field declared with `minimum: 100`. The schema that Claude receives describes it as a plain integer, and the field's description gains the text `{minimum: 100}`. The limit therefore reaches Claude as descriptive text and no longer as a schema constraint.

A fifth step can follow once the response arrives. A helper that validates responses compares the response with your original schema, including every constraint that was stripped out, so `minimum: 100` is still checked in your code. This step is conditional: it happens only if the helper validates responses.

The Java SDK is an exception to this pattern. It leaves schemas untransformed. It derives a schema from your Java class, and its local schema validation, a check that runs without sending a request, rejects constraints that structured outputs don't support. A constraint that another SDK's helper would move into a description is thus a validation failure in Java.